**Design note: Claude API authentication for a product with mobile, desktop, and web clients**

**Context.** The product has an iOS app, a macOS app, and a web app whose back end runs on Kubernetes. All three use the Claude API through one organization in the Claude Console.

**iOS and macOS apps.** These use App Attest, the authentication method that lets an iOS or macOS app call Claude straight from the device. Registering the apps is a setup task.

**Web app.** The browser never calls the Claude API. A credential in a page's code is readable by anyone who uses the page, so the front end talks to our back end, which holds the credential and makes the call.

**Back end.** The service authenticates with Workload Identity Federation (WIF), which gives it short-lived tokens. WIF needs an identity provider that issues a signed token saying what the workload is, and Kubernetes does this. An organization admin sets up WIF in the Claude Console, following the guide for our identity provider, so the plan reserves an admin's time.

**Request handling.** For each call from the front end, the back end creates a new request to the Claude API. We rejected forwarding the browser's request as it arrives, because the forwarded request would retain the browser's `Origin` header and the API would handle it as a request from a browser.

**Open tasks.**
1. Register the apps for App Attest.
2. Ask an organization admin to set up WIF.
3. Confirm that outgoing back-end requests carry no `Origin` header.